`/vendor-ai-review`, a skill in the ai-governance-legal plugin of anthropics/claude-for-legal, has Claude write a 1-page brief when a non-lawyer approaching signature of a vendor AI agreement has not reviewed it with an attorney. The brief is meant to be brought to the attorney. It covers the vendor and the use case, the key terms reviewed (data use, liability, auditability, model change, human review), where vendor positions diverge from policy, what is being accepted, what could go wrong, and what to ask the attorney.